Explanation, actions and results arrive mixed together when Claude runs code through the Claude API's code execution tool, so a client should check the type of every block it reads. Expect `text` for explanation, `server_tool_use` for actions, `bash_code_execution_tool_result` for execution output and `text_editor_code_execution_tool_result` for file operations. Some requests add a fifth type, `code_execution_tool_result`, which is possible when another tool names code execution in `allowed_callers`.